**Agent definitions as files in the repository**

A team may want its Claude Managed Agents setup to sit in version control like the rest of its project. That is the recommended arrangement: agents and environments are written as files, and a CLI command syncs the files to the platform. In-code creation, for instance `client.beta.environments.create` in the Ruby SDK, is the fallback for when provisioning has to be programmatic. The command that performs the sync is `ant apply`, part of the Anthropic CLI.